**Inline CloudWatch Logs policy for the AgentCore execution role**

This inline policy, added to the AgentCore execution role (the `<ROLE_NAME>` placeholder, for example `claude-code-agentcore-role`), is the documented fix in `anthropics/riv2025-long-horizon-coding-agent-demo` for the demo's missing CloudWatch Logs permissions. It grants five `logs` actions on log groups under `/aws/bedrock-agentcore/`.

```json
{
  "Version": "2012-10-17",
  "Statement": [{
    "Effect": "Allow",
    "Action": [
      "logs:CreateLogGroup",
      "logs:CreateLogStream",
      "logs:PutLogEvents",
      "logs:DescribeLogGroups",
      "logs:DescribeLogStreams"
    ],
    "Resource": "arn:aws:logs:<REGION>:<ACCOUNT_ID>:log-group:/aws/bedrock-agentcore/*:*"
  }]
}
```

LEARNINGS.md still lists a root fix as needed, which is to add `logs:*` to `AgentCoreCloudWatchPolicy` in the CDK stack.